Three world history teachers share a lesson and want to sort their end-of-class slips the same way. Piles labeled only "good", "okay" and "not yet" have produced three different judgments.

The Formative Check section of the social studies teacher plan in Anthropic's `k12-lesson-differentiation` skill requires an exit ticket with explicit sort criteria. The criteria must state what a student has to produce or demonstrate for that lesson's standard, and generic bucket labels without lesson-specific criteria do not pass.

The skill's example defines three groups. A "Got it" student states a claim and cites two sources with sourcing reasoning. An "Almost there" student states a claim and cites evidence, but the sourcing reasoning is missing or generic. A "Needs re-teaching" student cannot state a claim independently or cites without attribution. These descriptions are examples, and each plan writes criteria for its own standard.